Spring Security's OAuth 2.0 login can accept ES256-signed ID tokens from Sign in with Claude, a Beta Service, once it is configured with a resolver that returns ES256 as the expected algorithm. ES256 is the algorithm Anthropic signs with by default. Spring Security's Advanced Configuration reference for OAuth 2.0 login covers this setup.